An engineer on a payments team notices that old Claude Code conversations pile up on his laptop, and some of them include API keys that a script echoed. He wants fewer secrets lying around without giving up Claude Code.

Claude Code stores transcripts unencrypted, so the aim is to keep less and capture less. Three controls help:

- Lower the `cleanupPeriodDays` setting, which shortens how long Claude Code keeps transcripts.
- Add permission rules that deny reads of credential files, so a tool can't read such a file and copy its contents into a transcript.
- If he also works in Claude Desktop's Code tab, look at `desktopSessionCleanupPeriodDays`. By default, Code tab transcripts are kept at any age, and this setting gives them an age limit too. It has a version requirement, so he should check that his version supports it.